**Support reply: "I added my session to a project, and the report didn't pick it up"**

*Ticket:* On February 2, 2027, I started a Cowork session on claude.ai. On February 4, I added it to our research project. Our Claude cost report, grouped with `group_by[]=claude_project_id`, doesn't show the first two days under the project. Will it catch up?

*Reply:* It won't, and the report is behaving as designed. The usage and cost endpoints (in beta, with the header `analytics-usage-cost-2026-08-24`) look at whether usage had a project at the moment it occurred.

Your first two days fit both known cases of usage with no project. One case is usage from before a session was added to a project. The other is usage in certain kinds of session, which can have no project assigned. A Cowork session started on claude.ai is one example. A chat in Chat and Cowork unified, which brings Cowork's features into claude.ai chat, is another.

The date settles the outcome. Unassigned usage from December 15, 2026 (UTC) or later remains in the rows with no project, so your February 2 and 3 costs stay there even though the session now belongs to a project.

You may have seen colleagues' older sessions appear under a project after the fact. That can happen only for unassigned usage from before December 15, 2026 (UTC), which is the one category that can move.

The rule also protects what's already in your project's rows: usage that was assigned to a project when it occurred stays in that project.

To find the February cost, read the same grouped report and look at the rows with no project for those two days.